Two fields are enough to give Claude a way to pause until a deferred tool result is ready. A custom tool on the Messages API comes with a description and a JSON schema for its input, but this entry in `tools` leaves out both `description` and `input_schema` and states only a type and a name. It's the wait tool, which async tools need on Claude Opus 4.8 and newer models: the type is `wait_20261101` and the name is `wait`.

```json
"tools": [
  { "type": "wait_20261101", "name": "wait" }
]
```

The custom tools of the request are listed in the same array.